Permission prompts in the Claude Code VS Code extension received two changes in version 2.1.336. A prompt now warns before a worktree removal discards work. Separately, the answer labelled "allow all edits" now states that choosing it also allows deletes. Anthropic's changelog lists the worktree warning as an improvement and the new wording of the "allow all edits" answer as a change.